**Will upgrading the `ant` CLI stop all these deployment refusals?** *I heard 2.18.0 fixes `ant apply` rejecting deployments, so I assume the check is gone.*

The check remains; the upgrade removes one false alarm. Some older versions of `ant apply` read the `async_tools` field in the deployment response as an edit, and so refused deployments that nobody had touched. CLI version 2.18.0 or later avoids that.

From 2.18.0 on, `ant apply` refuses a deployment that was paused or unpaused since its last apply, even when the server paused it after a failed run. Each time that happens, check that nobody made other changes to your resources, since `--force` overwrites them. Then pass `--force` for that apply only. It doesn't unpause the deployment.